If **Test setup** fails in the Claude Console's **Connect storage** dialog for an Amazon S3 bucket that you built yourself, look at how the bucket's default encryption refers to its KMS key. Three forms cause a failure for Enterprise Frontier Safeguards (beta) customer-owned storage: a bare key ID, an alias ARN, and an alias name. The identifier that the bucket's default encryption must use is the key ARN.